Claude Security, which scans codebases, validates findings and generates targeted patches, connects to Anthropic's safety research, according to Anthropic. The company also says that it put these capabilities in defenders' hands first. Both points appear on the page for the webinar "Claude Security: Putting Claude to Work for Defenders", under the topic "Why Anthropic built this", where the company offers to explain the research connection and its reasons for building for defenders first.